**Q: The new MCP tunnel passed its test tool call. I'd like to free the cluster resources, so can the old beta install come down today?**

Only if two things have already happened: members have moved to the new connectors, and an Owner has removed the old connectors. A passing test call finishes just the first step of replacing a Claude Enterprise tunnel marked "This is a beta tunnel."

Once the connector work is complete, three steps remain, in this order:

1. Stop every install of the old tunnel.
2. Have the Owner archive the old tunnel, which is permanent.
3. Delete the old credentials for each old install.